# Three model lists that are easy to confuse

Anyone tuning prompt caching for long Claude API conversations meets three sets of models. They overlap heavily, but membership in one does not imply membership in another.

**List A: models that keep earlier thinking.** Claude Opus 4.5 and later (Opus 5.6 among them), Sonnet 4.6 and later, Haiku 5.5, Fable 5, 5.1 and 5.2, Mythos 5, 5.1 and 5.2, and Mythos Preview preserve previous-turn thinking blocks by default. With thinking enabled, a regular user message (anything other than a tool result) does not disturb their messages cache.

**List B: models with mid-conversation system features.** Opus 4.8, 5, 5.5 and 5.6, Fable 5, 5.1 and 5.2, Mythos 5, 5.1 and 5.2, Sonnet 5.5 and 5.6, and Haiku 5.5 accept system messages inside `messages`. They also accept `clear_at: "next_user_message"` reminders and `tool_addition` / `tool_removal` blocks, each of which requires its beta header.

**List C: models that can change effort without a cache loss.** Rather than editing the top-level effort setting, the conversation gains a system message whose content is empty, with the new level in place of the dots:

```
{"role": "system", "content": [], "output_config": {"effort": ...}}
```

The request must carry the beta header `mid-conversation-output-config-2026-07-01`. The models are Fable 5.1 and 5.2, Mythos 5.1 and 5.2, Opus 5, 5.5 and 5.6, Sonnet 5.5 and 5.6, and Haiku 5.5 (thinking on only).

A few models show how the lists differ:

| Model | A | B | C |
|---|---|---|---|
| Claude Sonnet 4.6 | yes | not listed | not listed |
| Claude Opus 4.8 | yes | yes | not listed |
| Claude Fable 5 | yes | yes | not listed |
| Claude Mythos 5 | yes | yes | not listed |
| Claude Opus 5.6 | yes | yes | yes |